**Why does Go complain about an assignment mismatch when I write `results, err :=` to read a beta message batch's results?**

That method returns one value, not two. In Anthropic's Go SDK (anthropic-sdk-go), `client.Beta.Messages.Batches.ResultsStreaming` returns only a `*jsonl.Stream[anthropic.BetaMessageBatchIndividualResponse]`. The other beta batch methods (`New`, `Get`, `List`, `Delete` and `Cancel`) return the usual `(value, error)` pair, which makes this one the exception. Assign it to a single variable:

```go
// query is an anthropic.BetaMessageBatchResultsParams
stream := client.Beta.Messages.Batches.ResultsStreaming(ctx, messageBatchID, query)
```

The arguments are a context, the batch ID string and an `anthropic.BetaMessageBatchResultsParams` query. The request goes to GET /v1/messages/batches/{message_batch_id}/results, and the stream's element type is `anthropic.BetaMessageBatchIndividualResponse`.